Route names should be written in lowercase when building the dictionary of specialized prompts for the routing sample in Anthropic's December 2024 Claude Cookbook notebook "Basic workflows". A key containing capital letters would not match, since the model's selection is normalized first and then looked up as is:

```python
route_key = extract_xml(route_response, "selection").strip().lower()
```

`extract_xml` reads the `selection` tag from the classification response, `.strip()` removes surrounding whitespace and `.lower()` removes capitalization. The direct lookup `routes[route_key]` comes afterward in the non-production Python function `route`.